**Q: My understanding is that the Linux transcription bot in the Zoom plugin for Claude listens in the background, so nobody in the meeting sees it. Is that right?**

No. In the "Transcription Bot (Linux)" guide of the partner-built Zoom plugin for Claude, the bot joins a Zoom meeting as a visible participant. The example code gives it the display name "Transcription Bot". Once inside, the bot captures raw audio and streams it to a transcription service. The guide names AssemblyAI and Whisper as examples of such services, and the list is open-ended. The transcription can happen in real time or after the meeting has ended. The bot itself is built with the Zoom Meeting SDK for Linux.